**Finding an in-process teammate's address or ID**

To read an in-process teammate's `name@team` address from an Agent result in Claude Code, look in `teammate_id`. To read its agent ID, use `agent_id`, which took on that value on October 5, 2026, in version 2.1.290. A related adjustment in that release concerned the teammate's subagents and forks, which no longer triggered TeammateIdle hooks.